**I'm new to all this. What is Claude in Chrome, and what can it actually do on a website?**

Claude in Chrome is a browser extension from Anthropic. It lets Claude see the page you're on and take actions in that page. Those actions include clicking links, typing text, navigating between pages, and filling out forms. Claude does this work using your existing logins, meaning it acts within the sites where you are already signed in. You talk to Claude through the extension's side panel, which Anthropic announced on August 12, 2026 had become a Claude Cowork session, the kind used in the Claude apps for longer, multi-step work.